**Is `MessageContentParam` a new concept or an old one renamed?**

*It appears in both our PHP and Ruby upgrade diffs, and I can't place it.*

It is the new name of the message content type in the SDKs for Claude API version `2026-10-21`, with `BetaMessageContentParam` as the beta name. In PHP these replace `MessageParam\Content` and `BetaMessageParam\Content`. In Ruby SDK v2 they replace `MessageParam::Content` and `BetaMessageParam::Content`, except for system messages, which use `SystemMessageParam::Content` or `BetaSystemMessageParam::Content`. PHPStan types take the new name too, so a PHP annotation that mentions `ContentShape` should now say `MessageContentParamShape`.